An engagement has wrapped up, and the small-firm attorney who ran it wants it off her working list. She hesitates, because she may need to look back at who the parties were.

The `close` subcommand of the `matter-workspace` skill suits this case. The skill is part of the product-legal plugin in Anthropic's `anthropics/claude-for-legal` repository, and the slug argument is the matter's short name:

```
/product-legal:matter-workspace close vendor-xyz-nda
```

Closing moves the matter's folder from `matters/<slug>/` to `matters/_archived/<slug>/`, both under `~/.claude/plugins/config/claude-for-legal/product-legal/`. The close date is logged in the matter's `history.md`, its dated log of events.

Archiving is not deletion, and `close` never deletes. A closed matter is no longer active, but it remains readable for retention and conflicts purposes, so she can still open its files later.